# Decision guide: how much freedom should an Agent Skill give Claude?

An Agent Skill is a set of instructions that Claude reads from a `SKILL.md` file when the Skill becomes relevant. Its degree of freedom is how tightly those instructions prescribe the work. Choose the level by looking at two properties of the task: how fragile it is and how much it varies.

| Level | Form of instruction | Choose it when |
|---|---|---|
| High | Text-based instructions | Multiple approaches are valid, decisions depend on context, heuristics guide the approach |
| Medium | Pseudocode or scripts with parameters | A preferred pattern exists, some variation is acceptable, configuration affects behavior |
| Low | Specific scripts, few or no parameters | Operations are fragile and error-prone, consistency is critical, a specific sequence must be followed |

**If the task resembles a code review,** use high freedom. List general steps: analyze structure and organization, check for potential bugs or edge cases, suggest readability and maintainability improvements, and verify project conventions.

**If the task resembles report generation,** use medium freedom. Offer a Python template to customize, with a signature such as:

```python
def generate_report(data, format="markdown", include_charts=True):
```

**If the task resembles a database migration,** use low freedom. Tell Claude to run exactly one command, without modifying it or adding flags:

```bash
python scripts/migrate.py --verify --backup
```

A picture helps when the choice is unclear. Imagine Claude as a robot exploring a path. On a narrow bridge with cliffs on both sides, there is one safe way forward, so it needs guardrails and exact instructions. In an open field with no hazards, many routes succeed, so general direction is enough.